Andre runs Claude Code tasks in sandboxes that are destroyed at a fixed age with no warning. Each time, the work is treated as though the machine had crashed.

For Claude Code self-hosted environments (public beta on Team and Enterprise plans, off by default), a signal-less host kill is indistinguishable from a crash. The control plane records a lost worker rather than a clean release, and the session requeues to another runner, the process that executes sessions.

When hosts die at a known wall-clock time without a signal, or with a grace period too short to drain, as with a sandbox lifetime cap or spot-instance reclamation, pass this flag to the runner:

```
--retire-at <epoch-seconds>
```

Andre sets it a few minutes before the destruction time, so the runner can release its sessions first. A turn that outlives the kill is still lost.